**Limits on searching HubSpot records**

A ceiling of 10,000 results, filter caps given as 5/6/18, and an eventual-consistency caveat all apply when searching the HubSpot CRM. A request may set `limit` no higher than 200 and uses a single sort, shaped as below. The other optional body fields are `filterGroups`, `query`, `properties` and `after`. According to the hubspot-api skill in Anthropic's claude-tag-plugins repository, the endpoint concerned is `POST /crm/v3/objects/{type}/search`.

```
{propertyName, direction}
```